# Team policy: budgets on Claude Managed Agents sessions

These rules apply to every service of ours that calls Claude Managed Agents (beta), whatever its language.

**Rule 1. Decide on a budget when creating the session.**
Creation is the only chance. A later update can carry a non-null `budget` only if the session already has one, so an unbudgeted session stays unbudgeted.

**Rule 2. Adjust by replacing the cap.**
Send a new `max_list_cost`, which is `maxListCost` in Java and PHP and `MaxListCost` in C# and Go. Write the amount in cents: "500" is $5. The cap can move up or down, provided it ends up strictly above the list cost consumed so far. A matching value is not accepted.

**Rule 3. Removing a budget needs a second reviewer.**
A removed budget can't be restored on that session. Removal is an explicit null, and it looks different in each codebase, so reviewers search diffs for these forms:

| Where | What to look for |
| --- | --- |
| CLI | `--budget null` |
| C# | `Budget = null` |
| Go | `Budget: param.NullStruct[anthropic.BetaManagedAgentsBudgetLimitParam]()` |
| Java | `.budget(Optional.empty())` |
| PHP | `requestOptions: ['extraBodyParams' => ['budget' => null]]` |
| Python | `budget=None` |
| Ruby | `budget: nil` |
| Rust | `.budget(Nullable::Null)` |
| TypeScript | `budget: null` |

The Go, Java, PHP and Rust forms deserve the closest reading, because they are not a plain null assignment to the field.